**A pairing session: two sets of upgrade instructions disagree**

Devon was moving a service from a 0.x release of the Anthropic Python SDK to 1.x, with a coding assistant that had the claude-api skill loaded. Halfway through, he called Priya over.

"The assistant made a change that doesn't match what I'm reading on GitHub," he said. "Which one do I trust?"

Priya asked what the assistant was working from. It was the skill's bundled upgrade file, which follows the pattern `{lang}/claude-api/sdk-upgrade.md`. "That file is the executable form of the upgrade guide," she said. "The guide in the SDK repository is the authoritative change list for taking the package across a major version. If the two say different things, the repository guide wins."

Devon turned his screen to show the page he had open:

`https://github.com/anthropics/anthropic-sdk-python/blob/main/MIGRATION.md`

"That's the right one for Python 0.x to 1.x," Priya said. "It gives the breaking changes with code from before and after each one, so compare the assistant's edit against the 'after' version and keep what the guide shows."

He asked whether the rest could wait, since the edit was small. Priya shook her head. Going from 0.x to 1.x is a major-version upgrade, she explained, and it brings a new minimum Python version along with the breaking changes. The same guide states that minimum and gives the upgrade command.

Devon redid the disputed edit to match `MIGRATION.md`, then checked the interpreter version in the service's build image against the minimum in the guide.